An administrator at a marketing-copy platform has received a client's key details, confirmed that the cloud account is the client's, and wants to register the key by clicking through a page instead of writing a script.

The Claude Console supports this for Enterprise Frontier Safeguards (EFS) on Claude Platform. With the Organization Admin role, the administrator opens the Data retention page at https://platform.claude.com/data-controls/retention, finds **Encryption keys**, and follows **Add key**. In the dialog box, they select **Use this key exclusively for one of your customers**, which marks the key as meant for a single customer. If the checkbox doesn't appear, the administrator closes the dialog box and adds the key with the Admin API instead. During the beta, a conversation with the Anthropic account team comes before registering a customer's key.